Before pasting a compile-and-fix prompt into Claude Code, a build engineer at a logistics firm notices bracketed blanks in the text and asks what belongs in each. The prompt is `05-survey-build.md` from Anthropic's Claude Code Migration Kit, and it has four placeholders. `[build command]` is the command that builds the whole codebase. `[module]` is the module granularity of the target, which decides how the errors get sliced. `[fixer model]` is the model for the fixers, which write patches, and `[reviewer model]` is the model for the reviewers, which check those patches.

He does not pick the two models on the spot. Both come from the Model plan that was signed off at the feasibility gate, so he copies them from that plan and supplies the build command and module granularity from his own project.